**Q: My report from the review-reputation skill (Anthropic's Small Business plugin) lists Yelp as "web, partial." I'm guessing that means Claude only saw some of my reviews?**

That's correct. Public review pages paginate, truncate and reorder, so a report built on the first page can look complete while new complaints sit on page two. The skill therefore tells Claude to label a web scrape as partial, as in this example from its gotchas file:

> Yelp (web, partial): 6 — page shows most recent only

Claude is also told to ask you once for an export of your reviews. According to the skill, that takes the owner two minutes and fixes every run afterward.